An IT director at a manufacturing firm has several groups using different Bitsight products: one watches the company's own security posture, another manages vendor risk, and a third follows threat intelligence. She wants to know whether one Claude connection works with all of those products.

The Bitsight MCP server, which connects Claude to an organization's Bitsight data and the full Bitsight API, works with four products:

- Security Posture Management (SPM)
- Continuous Monitoring (CM)
- Vendor Risk Management (VRM)
- Bitsight Threat Intelligence (CTI)

She can compare this list with the products her groups use. One condition matters for her planning. According to the Bitsight listing in the Claude marketplace, the server respects each user's Bitsight subscriptions, access groups, and role-based access controls, so a person reaches only data they are already entitled to see.